**Prep order on Kubernetes, for someone doing it the first time**

*Question:* I've got the new `.tar.gz` for self-hosted Claude Managed Agents downloaded, and that's as far as I've come. We're on Kubernetes. What happens next?

*Answer:* Before the maintenance window, work through these in order:

1. Extract the new archive.
2. Build images from it, tag them with its release number, and push them to your registry.
3. Copy the server values file, `cma-server-values.yaml`, and each sandbox values file, such as `cma-values.yaml`, into the top directory of the new archive.

When you push, leave the old sandbox image in the registry. Some existing sessions go on using it after the upgrade. The copied values files then need edits, starting with a top-level `release: 0.20.0` in every one.